**Total beginner here. I want to write my first Agent Skill on Claude Platform. Am I creating one file or several, and does the name matter?**

Think of it as creating a folder. An Agent Skill on Claude Platform is organized as a folder structure, and it uses a file format called `SKILL.md`. The name is written exactly that way, with `SKILL` in capitals and the `.md` extension. That gives you two things to learn before you write any content: how the skill's folder is laid out, and what format `SKILL.md` follows. Skills also have a defined loading behavior, which is worth reading about once the folder and the file make sense to you.